Questions about how businesses are spending on AI map to three adoption tools available to Claude users. Going by the names, `ai_index_get_adoption_by_sector` gets adoption by sector, `ai_index_get_adoption_by_size` gets adoption by size, and `ai_index_get_adoption` gets adoption with neither qualifier. The `ai_index_` prefix stands for the AI Index, one part of Ramp Data, and the tools belong to the Ramp Data MCP, listed as a plugin in the Claude marketplace.